Subdomains aren't covered when you allow a Model Context Protocol (MCP) host in self-hosted Claude Managed Agents. A server at `tickets.mcp.example.com` needs its own line even if `mcp.example.com` is present. Both names go under `mcp.allowed_hostnames` in the settings file:

```yaml
mcp:
  allowed_hostnames:
    - mcp.example.com
    - tickets.mcp.example.com
```

Put the lines in the existing `mcp` section if there is one, and then apply the change.